An IT technician at a publishing house is helping an editor link Claude Code to Asana and wants to know which values in the two halves of the setup have to agree. One pair matters in particular. In the setup that the Asana plugin describes for Asana's V2 MCP server, the port passed to `--callback-port` in the `claude mcp add` command must match the redirect URL registered in the Asana OAuth app.

The plugin's `/asana-setup` command uses 8080 in both places. The app's Redirect URL is `http://localhost:8080/callback`, and the command includes `--callback-port 8080`. Claude Code catches the OAuth callback on the editor's own machine, so the two have to point at the same port. An `invalid_redirect_uri` error indicates a redirect or port mismatch, and the technician would compare these two values if it appeared.